**How to manage ClaudeTag Slack channels with the Anthropic Go SDK**

In the Anthropic Go SDK (anthropic-sdk-go), `client.Beta.Organization.ClaudeTag` is a beta namespace that includes the services `SlackChannels`, `SlackWorkspaces` and `Bundles`. Their endpoints sit under /v1/organizations/claude_tag/ as slack_channels, slack_workspaces and bundles. The steps below cover `SlackChannels`, which has five methods. They assume that `client`, `ctx` and the channel's `id` string exist and that you populate each params value before the call.

1. **Create.** `New` sends POST /v1/organizations/claude_tag/slack_channels.

```go
channels := client.Beta.Organization.ClaudeTag.SlackChannels

var newParams anthropic.BetaOrganizationClaudeTagSlackChannelNewParams
created, err := channels.New(ctx, newParams)
```

2. **List.** `List` sends GET to the same collection path and returns `*pagination.PageCursor[anthropic.BetaClaudeTagSlackChannel]`, a cursor-paginated result.

```go
var listParams anthropic.BetaOrganizationClaudeTagSlackChannelListParams
page, err := channels.List(ctx, listParams)
```

3. **Read one.** `Get` sends GET /v1/organizations/claude_tag/slack_channels/{id}.

```go
var getParams anthropic.BetaOrganizationClaudeTagSlackChannelGetParams
current, err := channels.Get(ctx, id, getParams)
```

4. **Change it.** `Update` sends POST to that per-channel path.

```go
var updateParams anthropic.BetaOrganizationClaudeTagSlackChannelUpdateParams
updated, err := channels.Update(ctx, id, updateParams)
```

5. **Remove it.** `Delete` sends DELETE /v1/organizations/claude_tag/slack_channels/{id}.

```go
var body anthropic.BetaOrganizationClaudeTagSlackChannelDeleteParams
deleted, err := channels.Delete(ctx, id, body)
```

The variables `created`, `current` and `updated` all have the type `*anthropic.BetaClaudeTagSlackChannel`, so one helper function can handle all three. The variable `deleted` has its own type, `*anthropic.BetaClaudeTagDeletedSlackChannel`, and cannot be passed to that helper. Check `err` after every call, since each method returns an `error` as its second value.